An investor who follows AI training startups sees a demo of a simulated city and asks who built it and what larger question lies behind it. The demo is Sim Francisco, a model of San Francisco's population that placed second at Anthropic's Claude Opus 4.8 Build Day hackathon in June 2026. Its builders, Tanmayi Priya Dasari and Tejas Prabhune, are electrical engineering and computer science majors at UC Berkeley who met through the Machine Learning club on campus. For Prabhune, the project doubles as a test for the post-training company he is building. There he is working out whether simulated personas can stay consistent enough to train models on long-horizon tasks.